`ENDED`, a value of `MessageBatch.ProcessingStatus` in the Anthropic Java SDK, marks a Claude Message Batches API batch as finished. A wait loop tests `batch.processingStatus()` against it, and the test must be `equals`, because the method returns a class and not a Java enum. Until the status matches, the loop sleeps for 60 seconds and retrieves a fresh `MessageBatch` through the SDK client.

```java
while (!batch.processingStatus().equals(MessageBatch.ProcessingStatus.ENDED)) {
    Thread.sleep(60_000);
    batch = client.messages().batches().retrieve(batch.id());
}
```